**Meaning of `is_coordinated`?**

*Saw it in a Claude Compliance API project response. What does it tell me?*

It says what type of conversations the project holds. In the response from `GET /v1/compliance/apps/projects/{project_id}`, `is_coordinated` is a boolean. When it is true, the project's conversations are remote sessions. When it is false, they are chats.

Check it before interpreting the rest of the record, since several other fields depend on it. With `is_coordinated` true, `chats_count` counts remote sessions, `is_private` is always true, `deleted_at` is always null, and `updated_at` changes only when the project's own record changes. It is also the right field for determining a project's kind, which the ID prefix should not be used for.